`max_tokens` needs extra room when Messages API code that ran without thinking moves to Claude Sonnet 5.6, because thinking takes time and uses output tokens. These increases apply at `low` effort:

| Use case | Recommendation | Raise `max_tokens` by |
| --- | --- | --- |
| Coding, agents, and documents | Move to Claude Sonnet 5.6. | About 16,000 |
| Classifiers | Move to Claude Sonnet 5.6. | About 1,024 |
| Chat and support | Test first, because replies can start later. | About 1,024 |